When an organization needs to deploy enterprise-grade MCP servers (servers that use the open MCP standard) for Claude Desktop, the mechanism for doing so is desktop extensions. Claude Desktop supports them, and it also has a desktop extension allowlist that can be enabled. Deployment guidance appears in the Claude Help Center article called "Deploying enterprise-grade MCP servers with desktop extensions."